Millions of product builders and designers across the world is the audience claimed in the Claude marketplace listing for one design reference platform. The stated aim is to help these builders and designers "design better digital experiences". The platform is Mobbin, which offers user interface (UI) and user experience (UX) references for mobile apps, web apps and websites. Both the figure and the aim are the listing's claims.